**The four fields of `provider_config`**

`provider_config` contains `type`, `account_id`, `bucket_name` and `region` when an Amazon S3 bucket is registered as an External Storage, Anthropic's record of a bucket for customer-owned storage in Enterprise Frontier Safeguards (beta). For S3, `type` is `aws`. `account_id` takes the 12-digit ID of the AWS account that owns the bucket. The last two fields give the bucket's name and the AWS region that it's in.

```json
{
  "type": "aws",
  "account_id": "111122223333",
  "bucket_name": "acme-claude-retention",
  "region": "us-east-1"
}
```